**Our vendor has a web dashboard. Couldn't Claude just automate clicking through it instead of me exporting a file every week?**

It could, but the build-connector skill in Anthropic's Small Business plugin treats that choice as the bad pattern when the only reason is that a screen-level workaround is more automatic than a weekly export. Automation that drives a tool's web interface breaks whenever the page changes, and it gives no warning when it does. The skill's good example has Claude explain this and propose the export:

```
I could automate this by driving their web interface, but it'd break any time
they change the page and you'd get no warning.

Can you export the CSV once a week instead? Less clever, still working next
year.
```